**Q: Does Anthropic's knowledge-work-plugins repo have anything on putting graphics over someone's webcam in Zoom?**

Yes. The Zoom plugin, at `partner-built/zoom-plugin` in the knowledge-work-plugins GitHub repository, is a Claude plugin for planning, building and debugging Zoom integrations. Its `zoom-apps-sdk` skill includes an example guide, `examples/layers-camera.md`, on camera mode in the Zoom Apps SDK Layers API. Camera mode overlays graphics on the user's own camera feed, and the guide names three uses for it: virtual camera effects, branded frames and interactive overlays. It contains a quick start, a warning about drawing before the camera renderer has initialized, and sample code for a branded frame and a name tag.